**Code with Claude: An Overview**

Code with Claude is a series of developer events that Anthropic hosts. Each event lasts a day and has three kinds of content. Hands-on workshops let participants do practical work, live demos show new capabilities, and conversations bring attendees together with the teams behind Claude.

The intended audience is technical. Anthropic designed the series for software developers, engineers, and technical leaders who are building with AI. Prior experience with Claude is not a condition for finding something suitable: Anthropic says that sessions are tailored to different levels, so a person who is just getting started with Claude and an experienced builder can each find sessions that fit.

Anthropic scheduled the series across three cities, one day in each. San Francisco came first on the calendar, on May 6. London was set for May 19, and Tokyo was set to close the sequence on June 10. The gap between the first and second events is thirteen days, and the Tokyo date falls about three weeks after the London one.

Cost does not separate the ways of taking part. A seat in the room at Code with Claude is free, and access to the livestream of the event is free as well.